Engineers building a warehouse-inventory assistant already run a service that signs short-lived tokens for their servers. They would like their back end to prove its identity to `auth.claude.com` with those tokens.

Claude Platform OAuth (beta) supports this through JWT client authentication (RFC 7523) at the pushed authorization request (PAR), token, and revocation endpoints. The credential is a client assertion: a short-lived JWT that the team's identity provider signs and the back end sends to authenticate its OAuth app. Each `POST` body includes these parameters:

```json
{
  "client_id": "YOUR_CLIENT_ID",
  "client_assertion_type": "urn:ietf:params:oauth:client-assertion-type:jwt-bearer",
  "client_assertion": "JWT_FROM_YOUR_IDENTITY_PROVIDER"
}
```

This is a variation of `private_key_jwt`. The assertion's `iss` is the identity provider's issuer, and its `aud` is the app's configured audience, not the client ID or the endpoint's full URL. Credentials placed in a URL query string are rejected.